**How to turn the ONCALL.md template into a team policy**

`templates/ONCALL.md`, in Anthropic's On-Call Kit (anthropics/oncall-kit on GitHub), is a blank standing on-call policy for a team that has Claude in its incident channel.

1. **Copy the file to the repo root.** Every `{{...}}` placeholder gets filled during Phase 2 (Interview) of oncall-setup. Suggestions mined from the team's history may show up as comments, but a human chooses each policy value.

2. **Say how an incident is declared.** An incident exists only once a person declares it; Claude is limited to proposing one. The template's sample methods are "start a thread here beginning 🔴 INC:" and "tag the pager incident ci-infra". The chosen method has to agree with the `incidents` binding in `STACK.md`, which maps capabilities to connected tools.

3. **Set the zombie sweep periods.** This sweep surfaces open incidents that nobody has updated, so that people close or update them. The morning sitrep (situation report) has a placeholder of `{{24h}}`, and the weekly handoff has `{{72h}}`.

4. **Fill the paging table.** Its skeleton is:

```
| Signal | Page when | Sustain | Exempt when |
|---|---|---|---|
| {{e.g. pipeline error rate}} | {{> N%}} | {{M min}} | {{known deploy window; see Deploy windows}} |
```

The criteria are deliberately plain English, which leaves room for judgment clauses such as "not during a known deploy window". Observations that fall short of the criteria go into `lessons.md` for the morning sitrep (rule 3 of the kit's `CLAUDE.md`).

5. **Make later changes by PR**, because the file is policy.